**Once `/policy-redraft` writes a draft, I figure the gap gets flipped to in-progress in the regulatory-legal tracker, so my team can see someone's on it. Correct?**

No, the tracker stays as it was. The `/policy-redraft` skill in the regulatory-legal plugin (Anthropic's claude-for-legal repository) does not change the gap tracker at all. It doesn't mark the gap closed, doesn't mark it in-progress and doesn't touch the `notified` field.

If you want a paper trail showing that a redraft exists, you or the policy owner can update the gap entry with a resolution note once the redraft has been applied and approved. The command the skill points to for that is:

```
/regulatory-legal:gaps --close
```